`server-side-fallback-2026-06-01` and `server-side-fallback-2026-07-01` are the two beta values that the Claude API accepts for server-side refusal fallbacks. The array form of the `fallbacks` parameter works with either one. The scalar form, `fallbacks: "default"`, needs `server-side-fallback-2026-07-01`. Any other `server-side-fallback-*` value returns a 400. These TypeScript option pairs for `client.beta.messages.create` are both valid:

```typescript
// array form
betas: ["server-side-fallback-2026-06-01"],
fallbacks: [{ model: "claude-opus-4-8" }],

// scalar form
betas: ["server-side-fallback-2026-07-01"],
fallbacks: "default",
```